An IT administrator at a clinic network, set up as a HIPAA organization, keeps a spreadsheet of which staff agreed to move their design work to a new home after reading an on-screen notice. Collecting the answers by email is slow.

The Compliance API activity feed already holds this. The activity `design_project_statement_accepted` records that a member at a HIPAA organization chose to move Claude Design projects to claude.ai artifacts after being shown a statement about the move. He can request only that type:

```
GET /v1/compliance/activities?activity_types[]=design_project_statement_accepted
```

Each activity has an `actor` and an `action` field, which records what the member chose to do. `action` takes one of two values, "move" or "unspecified", so his import script should accept both. A page can hold fewer than `limit` activities while `has_more` is `true`, so the script keeps paging until `has_more` is `false`.